After her employer restricted Claude Code add-ons, a data journalist named Mei notices that a plugin she installed partly works and partly doesn't. She assumed it would be blocked completely.

Her employer turned on `allowManagedModsOnly`, an option of Claude Code's built-in `sec-default` plugin. It keeps out only a person's hooks module, the code that hooks the engine's events. No hook, tool or command of that module joins the session. The plugin itself continues past the user tier, where a person's plugins sit, with `provides.modules` emptied. Its other parts therefore load unless the organization's prepended or appended mods refuse or narrow it, and a person's mods are not asked.

The module's top-level code still runs once, in the closed context in which every hooks module is evaluated. No call on `$`, the object through which a module calls the engine, is served.